Ingrid, an IT administrator at a shipping firm, uploads a zip of her plugin collection for a trial check. The answer says it is not valid and counts zero plugins, and she wants a fixed value that her script can match on.

In the report from Validate Plugin Marketplace Archive (`POST /v1/organizations/plugin_marketplaces/validate_archive`, Plugins API), that value is `manifest_error_code`, the stable identifier for `manifest_error`. One example is:

```json
"manifest_error_code": "marketplace_sync_manifest_not_found"
```

`manifest_error` is set when nothing could be validated: the archive could not be read, or `marketplace.json` is missing, malformed or over a limit. `marketplace_sync_manifest_not_found` is not among the try-again-later codes such as `marketplace_host_timeout`, so it usually means something to fix, which `manifest_error` describes. More codes may be added. The Plugins API is for Claude Enterprise organizations only, excluding those with HIPAA readiness enabled.